A yoga-studio scheduling startup intends to step back one version now and try the upgrade again next month. Its engineer expects the tuned configuration of the newer version to be waiting when that day comes.

Repeating an upgrade of self-hosted Claude Managed Agents overwrites the new release's configuration files, so they need to be copied before the rollback. This step is the same whether the engineer redeploys the old release or restores a database backup.

On Kubernetes, save a copy of the new release's values files. On Docker Compose, save `.env` and `compose.config.yaml` from the new Compose directory. Those two Compose files might hold the only copy of a secret, which would be gone once they're overwritten.